# Before and After: Counting Message Batch Outcomes in Rust

A developer wants a tally of how the requests in a Message Batch turned out. A Message Batch is a group of Claude API requests submitted together, handled here with the Anthropic Rust SDK through `let batches = client.messages().batches();`.

## Before

```rust
batch = batches.retrieve(&batch.id).await?;
if batch.processing_status == MessageBatchProcessingStatus::Ended {
    println!("All requests answered");
}
```

The printed claim goes too far. Like `batches.create`, `batches.retrieve` returns the batch object, with fields such as `id` and `processing_status`. The outputs of individual requests are obtained from `batches.results`, which this version never calls.

## After

The file begins with the imports used for building, polling and reading batches:

```rust
use anthropic::types::messages::StopReason;
use anthropic::types::messages::batches::{
    BatchCreateRequest, BatchCreateRequestParams, MessageBatchProcessingStatus, MessageBatchResult,
};
```

Once the batch has ended, each result line is pulled with `try_next` until `None` marks the end:

```rust
let (mut complete, mut stopped, mut failed, mut rest) = (0, 0, 0, 0);
let mut results = batches.results(&batch.id).await?;
while let Some(line) = results.try_next().await? {
    let id = line.custom_id;
    match line.result {
        MessageBatchResult::Succeeded(result) => match &result.message.stop_reason {
            Some(StopReason::EndTurn) => complete += 1,
            _ => stopped += 1,
        },
        MessageBatchResult::Errored(_) => failed += 1,
        other => {
            eprintln!("[{id}] {}", other.kind());
            rest += 1;
        }
    }
}
println!("{complete} complete, {stopped} stopped, {failed} failed, {rest} other");
```

The `stopped` counter covers messages that succeeded as requests but ended for another reason, such as being refused or cut off. The `rest` counter exists because a canceled or expired request belongs to neither the `Succeeded` nor the `Errored` variant. For those, `other.kind()` reports which kind of result came back, next to the request's `custom_id`, the identifier chosen when the request was built.